While reviewing a collaborator's data, an immunologist notices that a cluster of cells each shows expression of only about 120 genes. She wonders whether these are a quiet cell type or a sign that something went wrong in the experiment.

The relevant metric is gene detection: the number of genes with at least 1 count in a cell. According to the scverse QC guidelines that ship with the single-cell-rna-qc skill in Anthropic's bio-research plugin, the typical range is 200-5,000 genes per cell. Low values indicate poor capture, and very low values, under 200, suggest technical failures. Her cells at 120 genes fall into that red-flag range. The guidelines also state that gene detection correlates strongly with count depth, the total UMI/reads per cell, so she can check whether the same cells also have few total counts.